**Q: Managed agent has to install dependencies before it runs our tests. Network is `limited`. What do I flip?**

Set `allow_package_managers: true` in the networking settings of the Claude Managed Agents environment, which is the config that defines the sandbox your agent's tools run in. Under `limited` networking you allow only what the job needs, and package installation has this dedicated flag.

Installing packages is no reason to move to `unrestricted`. That mode is for agents that must reach hosts you can't list ahead of time. Keep `limited`, turn on `allow_package_managers` because this job installs dependencies, and leave it off for jobs that install nothing. MCP servers are handled separately, through `allow_mcp_servers: true` or entries in `allowed_hosts`.